Whenever his consultancy signs a new customer, Diego wants that engagement to get its own separate area inside the company's Anthropic organization, set up by the same TypeScript job that creates the repository and the chat channel.

In the Anthropic TypeScript SDK, that job calls the beta workspaces resource, `client.beta.organization.workspaces`. `create`, `retrieve` and `update` each return a `BetaWorkspace`, and `list` returns a `BetaWorkspacesPage`. The methods that address one workspace take its ID first.

```ts
// client: the SDK client; params: the request parameters
const workspaces = client.beta.organization.workspaces;

await workspaces.list({ ...params });                  // GET  /v1/organizations/workspaces
await workspaces.create({ ...params });                // POST /v1/organizations/workspaces
await workspaces.retrieve(workspaceID, { ...params }); // GET  /v1/organizations/workspaces/{workspace_id}
await workspaces.update(workspaceID, { ...params });   // POST /v1/organizations/workspaces/{workspace_id}
```

Diego's job can call `list` first to see which workspaces already exist, then `create` the new one, and use `update` when an existing workspace needs changing.